A user who needs to reorder the sequence of workflow rules in Zoho CRM can ask Claude to do it. Claude can likewise list the existing rules, update them, or create new ones, as well as manage task actions and review how workflows are configured. All of this falls under workflow automation, one of the capabilities in the Claude marketplace listing for the Zoho CRM connector.